`Claude Code can't read the keyboard here` is the message for an interactive session whose standard input isn't a terminal. Running `claude` without `-p` starts such a session, which needs a terminal as the source of keystrokes. Stdin stops being a terminal when it is piped, redirected, or supplied by the program that launched `claude`. Windows prints the message in that case, while macOS and Linux print it only if `/dev/tty` can't be opened. Versions before v2.1.287 didn't print it.